Clinical registry abstraction questions, the questions trained abstractors answer when preparing patient records for a registry, are not simple lookups in a database. Anthropic's April 8, 2026 article on Carta Healthcare gives two examples. Answering "what was the most recent glucose before the procedure?" requires knowing the exact procedure start time and then finding a lab value that precedes it. Answering "was aspirin prescribed at discharge?" requires distinguishing a medication ordered for the patient to take home from one administered during the stay.